**Got a 429 from the token endpoint while refreshing a Claude sign-in. Is that refresh token burned now?**

Retry with the same `refresh_token`. For signing in with Claude (a Beta Service), that's the rule for three cases: a 429, a 5xx, or no response at all. Before you resend, wait at least as long as any `retry-after` header says.

The retry can still fail. If the earlier request actually completed, the refresh token was already replaced, and you get `invalid_grant`. At that point, sign the person in again. Retrying applies only to those three cases: once a response has given you a replacement `refresh_token`, don't send the old one, since that might also end your newest tokens.